Something in Fatima's Claude Code setup was off after she moved to a new laptop. She ran the built-in health check, read through the report, and began copying each problem into the chat so that Claude could help her repair it.

The command she used was `/doctor`, and Claude Code 2.1.105 (April 13, 2026) shortened her routine. That release improved the `/doctor` layout with status icons, so the state of the reported items was marked visually. It also added a shortcut: pressing `f` had Claude fix the reported issues.

On version 2.1.105, the steps for Fatima were to type the command inside a session:

```
/doctor
```

She then looked over the status icons and pressed `f`, with no copying and pasting of problem descriptions into the prompt.